**A rule that fired in claude.ai stayed silent in Claude Code**

*Same kind of tool call, different outcome. How do I make Inference hooks rules less brittle?*

The Inference hooks protocol (Claude Enterprise only) defines fields, not the values a particular tool arrives with. `tool_name`, `input` fields, and `tool_info` values can vary across Claude products and conversations, and can change over time. Four habits help your AI security server cope:

1. Scan the whole `input` for sensitive content, which works however the tool is labeled.
2. Deny when any single value matches. A rule requiring several matches lets the call through once one differs or is missing.
3. Pick a verdict for calls that match no rule, since unseen names will arrive.
4. Log incoming `tool_name` and `tool_info` values and review them regularly.